An owner who wants to handle a local business's online presence from inside Claude, or an agency that wants to do so for all of the locations it manages, can find a plugin for that job in the Claude marketplace. The work runs through Windsor.ai and covers things such as Google Business Profile reporting and answers to Google reviews. That plugin is named Windsor.ai for Local Business.